fal Agent, the Claude-powered creative agent built on the fal generative media platform, helps teams turn briefs into finished content using natural language, as fal's Claude Marketplace listing describes it. To get from a brief to a finished piece, the agent orchestrates multi-step workflows. Those workflows generate creative assets, edit them and refine them.